# Picking payload sizes for a load test

Before launch, a sheet music distributor wants to load-test the service that screens what staff send to Claude, and the developer needs realistic request bodies. The service is an AI security server for Inference hooks (Claude Enterprise only), which receives prompt, tool call and file frames. File checks are in beta.

Three sizes cover the range:

- A small JSON body stands in for a file frame without content.
- About 40 MiB represents a file frame with content at the default file size limit of 30 MiB, because such a frame is about a third larger than the file.
- 64 MiB is the ceiling, which a frame of any kind never exceeds.

Send all three uncompressed. Anthropic doesn't compress these requests, so a test that gzips its bodies would understate the bytes that cross the network.